`*.claudeusercontent.com` is the sandboxed origin from which the viewer on claude.ai loads each artifact, the interactive page that Claude Code publishes from a session. An organization that restricts outbound network access should add this domain to its allowlist alongside `claude.ai`. Artifacts can also load fonts and JavaScript libraries from third-party hosts: typefaces from Google Fonts, and scripts from cdnjs, Tailwind, jQuery, unpkg, Plotly, and selected paths on jsDelivr such as `/npm/`.